Prompts longer than 5,000 characters can once more be passed through `vscode://anthropic.claude-code/open` links. Accepting a proposed edit takes only a save of the diff, without clicking inside it beforehand. Installing a plugin prompts just for the required options lacking a default and shows no restart banner once they are saved. All three changes belong to release 2.1.337 of Claude Code for VS Code.